**Q: My connector is named `workspace`, and my Claude Code cloud session ignores it. It used to show up after the connector list refreshed. How do I get it back?**

Rename the connector. `workspace` is a reserved name, and cloud sessions and Remote Control sessions already skipped connectors with reserved names at startup. Claude Code 2.1.354 (December 21, 2026) changed both kinds of session to skip such a connector when the connector list updates as well, so waiting for a refresh doesn't bring it in. `workspace` is one example of a reserved name, and the same rule covers the others. Giving the connector a different name is the way to use it in these sessions.